`match` and `action` are the two nested objects in the example response of Get Bundle Domain, the Claude API's beta Claude Tag endpoint that returns one network rule of a Bundle. `match` has five fields there: `condition`, `hosts`, `methods`, `path_patterns` and `ports`. `action` is an object with a `type` field, not a bare string:

```json
"action": {
  "type": "allow"
}
```